# When does it take effect? A timeline of a Managed Agents coordinator

Settings on a Claude Managed Agents (beta) coordinator, an agent that delegates to a roster of other agents, are checked and applied at different moments. Following one agent through four of them shows where each rule acts.

**Monday: the agent is saved.** The coordinator and its two roster members are validated together. If any of them pins an inference geography through `model.inference_geo`, all three must pin the same value; otherwise all three must leave it unset. A mixed group would be refused with a 400 validation error. This one is uniform, so the save passes.

**Tuesday: two sessions are requested.** Session A is created normally. The request for session B includes a `model` override that changes the coordinator's pin while the members keep theirs. Monday's successful save offers no protection, because the uniformity check runs again, and B is rejected with a 400.

**Wednesday: the type changes.** The agent is moved with `agents.update()` from the older `coordinator` type to `multiagent_20261001` with dynamic workflows enabled. Session A is still open, and it keeps the `multiagent` block it had. It remains a `coordinator` session that cannot start workflow runs.

**Thursday: a new session starts a run.** Session C is created after the update, with a budget, since each agent in a run uses tokens. Given a task with many pieces, the agent writes a workflow, which is a program that runs many agents in phases and combines their output. The server carries it out in the background as a workflow run. The agent ends its turn, which it is allowed to do, and the run goes on.